# Code review: two edits that break the Claude prompt cache

This Python change modifies the arguments of a Messages API request for `claude-opus-5-6` in the middle of a conversation that relies on prompt caching.

```python
request["system"] += "\nAnswer in French from now on."
request["tools"].append(refund_tool)
```

**Line 1.** The top-level `system` field caches well only while it stays fixed, because it belongs to the stable prefix that later turns read from cache. Appending to it changes the beginning of the prompt, and the cache for everything that follows is invalidated. Append a mid-conversation system message after the latest user turn instead:

```python
request["messages"].append({
    "role": "system",
    "content": [{"type": "text", "text": "Answer in French from now on."}],
})
```

The prefix is preserved, so the next request gets its cache read, and the sentence still counts as a system instruction rather than as ordinary user text. This feature is stable on `claude-opus-5-6`.

**Line 2.** The `tools` array comes first in the cached prefix, so touching it invalidates the cache for the entire conversation. Mid-conversation tool changes exist for this case. They are in beta, and on the Claude API they are turned on with the `inline-tools-2026-09-15` beta header.

Move `refund_tool` into the original `tools` array. A declared tool is offered from the start of the conversation by default, so set `defer_loading: true` on it to keep it withheld. When refunds become relevant, surface it with a `tool_addition` block in a `role: "system"` message. A `tool_removal` block can withdraw it later, and another `tool_addition` would offer it again.